`estimated_tokens` values don't follow a fixed schedule. These approximate reasoning-token counts, which the Claude API adds to `thinking_delta` stream events when a request sends the `thinking-token-count-2026-05-13` beta header, come at irregular intervals. A progress counter built on them can therefore stand still for a while. A gap between two estimates isn't evidence that the response has stalled.